Advisor model compatibility in Claude Managed Agents (beta; no advisors on Amazon Bedrock) has two requirements. The advisor, which the primary thread consults for guidance, must meet a minimum capability level, and it must be at least as capable as the agent's own model, so equals can pair. Valid pairs follow the advisor tool's model compatibility table; a `claude-sonnet-5` agent with a `claude-opus-5-6` advisor is one example. Saving an agent or creating a session with an invalid pair returns a 400 validation error. If the pair is found invalid when a consultation starts, that consultation alone fails and the session continues.